Devon split the long event configuration of his Claude Code plugin into several smaller files, and he assumed he could point the main file at each of them and let Claude Code pull them in.

That assumption fails. The plugin-structure skill (plugin-dev plugin, anthropics/claude-plugins-official) calls this layout event-based hook organization. Hooks are what Claude Code calls when a matching event occurs, and here each event type gets its own file, such as `pre-tool-use.json`, `post-tool-use.json` and `stop.json`, while `hooks.json` combines them. The combination is sketched like this:

```json
{
  "PreToolUse": ${file:./pre-tool-use.json},
  "PostToolUse": ${file:./post-tool-use.json},
  "Stop": ${file:./stop.json}
}
```

Claude Code doesn't support file references of this kind, so the sketch cannot be used as written. Devon needs a build script that merges the per-event files into the `hooks.json` that the plugin ships.